**Grouping by `claude_project_id` with a parent organization's key**

The group-by value `claude_project_id` gives one row for each project in Claude Platform's Usage and Cost Analytics API (beta header `analytics-usage-cost-2026-08-24`). When the request uses a parent organization's key, which reports across child organizations, only one combination of settings is allowed:

- No other dimensions, such as `model`, in `group_by[]`.
- `time_bucket_width` is `1d` or not set.
- The range is at most 31 days.

```
group_by[]=claude_project_id
```

`cost_type` and `token_type` don't count as other dimensions. A request that breaks a limit returns a `400` error.